The system prompt for a hotel concierge app built on the Claude API holds a paragraph about never confirming unavailable room upgrades. Reading eval transcripts, the team sees the paragraph making the assistant stiff in several cases and sees no benefit anywhere, so they propose deleting it.

Transcripts give a one-sided view. They show what a prompt block makes the model do, but they do not show what it prevents or what it enables without visible action. A false upgrade promise that never happened leaves no line to read.

When hill-climbing (repeatedly changing a Claude-powered app and rerunning a fixed eval), a proposal to remove a block should name the cases expected to regress as well as those expected to recover. Here the proposal would list the stiff-tone cases as likely recoveries and the sold-out-suite cases as likely regressions.